Finding out what context is worth on a given task takes a yardstick and two runs. The yardstick is a two- or three-line description of good output that even a stranger could apply. In the first run, the AI model gets only the bare request. The second run happens in a fresh conversation and opens with a style guide, a past example, or constraints. Both results are then judged against the description. Claude Academy's AI Capabilities and Limitations course titles this comparison "Cold start vs. context," the first probe of its Before-and-After exercise.